**We run on Claude Models on Google Cloud (Anthropic managed). Is there server-side data on which user profile IDs Anthropic actually got?**

Yes. On that platform and on the Claude API, a usage report measures what Anthropic received. Call the usage endpoint with these parameters:

```text
group_by[]=user_profile_id
limit=1000
```

Leave `time_bucket_width` out, and choose a short, recent range, such as one day. The results are grouped by user profile, the record that identifies each of your end customers.

The Usage and Cost Analytics API is in beta. It has its own beta header and its own credentials to send, so check its page for both before you make the call.